**Q: Which `ant` CLI flags shape the output when the Claude API call fails?**

There are two, and each mirrors one of the regular output flags. `--transform-error` is the counterpart of `--transform`, and `--format-error` is the counterpart of `--format`. They work the same way as the regular pair but act on error responses. As an illustration, `--transform id` on a list endpoint picks out IDs from the results, while `--transform-error error.message` picks out the message field from an error response. If the expression given to `--transform-error` matches nothing, the CLI prints the whole response body.